**Our standard base image has Node.js 20, with bash under `/usr/local/bin` and on `PATH`. I figure that's plenty for a TypeScript `EnvironmentWorker` in a self-hosted Claude Managed Agents sandbox?**

It falls short twice. The SDK helpers require bash at exactly `/bin/bash` and don't consult `PATH` to find it, so a copy in `/usr/local/bin` doesn't count. That rule holds for Python and Go workers as well. The TypeScript SDK also needs Node.js 22 or later, so version 20 is too old.

While rebuilding the image, confirm that `unzip` and `tar` are present. For those two, being on `PATH` is the requirement. Only TypeScript needs them, because the Python and Go SDKs extract archives with their standard libraries.